A small architecture firm is merging with a larger practice, and its office manager, Tomás, has been told to shut down the firm's whole Claude Team workspace. Removing one colleague isn't the goal. The entire organization should go.

Deleting an organization's Claude for Work account (Team or Enterprise plan) or its API account is handled by Anthropic's Support team, so the firm needs to reach out to Support. The identity of the requester matters: an organization-level deletion request must come from the account's Primary Owner.

Tomás doesn't hold that role, since the firm's founding partner is the Primary Owner. He drafts the message, and the partner sends it to Support herself. The same rule would apply if the firm were closing an Anthropic API account.